Read AI, an AI meeting notetaker, comes with five suggested uses in its Claude marketplace listing, all carried out inside Claude. Users can draft follow-up emails from a sales call, turn a customer interview transcript into product requirements, or recap a week of standups. They can also prepare for the next meeting with context from the last one, or update a CRM (customer relationship management system) with call notes.